Ten minutes is how long the Anthropic Python SDK allows a Claude API request by default before timing it out. An application that wants a different limit supplies a float measured in seconds when it builds the client, so 20 seconds is written as `20.0`. The constructor argument that receives this number is `timeout`.

```python
import anthropic

# 20 seconds instead of the 10-minute default
client = anthropic.Anthropic(timeout=20.0)
```